One lookup answers two questions on three platforms. If a model such as Claude Sonnet 5.6 has preserved thinking (the rules for using reasoning from previous turns) in the Messages API on Claude Platform on AWS, the Claude API, or Claude Models on Google Cloud (Anthropic managed), it is listed for Managed Agents there too. The shared count is seven on the AWS offering and nine on the other two. No other platform lists the feature for Managed Agents.